Nadia, a screenwriter's assistant at a production company, loads whole seasons of scripts and finds less room than she expected. Her administrator says the deployment accepts million-token requests for that model.

In Claude Desktop on third-party (3P), a chat, task, or Code session on an `inferenceModels` entry (an item in the picker's model list) without `supports1m` assumes a 200K-token context window in two cases. One is an ID for a model without a native 1M window, such as `us.anthropic.claude-opus-4-6-v1`. The other is an unrecognized ID, such as a gateway routing alias, whose entry doesn't set `behavesAs`, the field that names the Claude model behind the ID.

Nadia's model is `us.anthropic.claude-opus-4-6-v1`, so 200K applies. Because the deployment accepts 1M-token requests for it, the administrator can set a larger context window. `supports1m: true` adds a picker entry ending in **1M**; without that provider support, its requests fail.